**`display_name` and `geo` in external key creation**

`display_name` and `geo="us"` appear in each documented Python SDK call to `client.organization.external_keys.create()`, whether the customer-managed encryption key (CMEK) is held in AWS KMS, Google Cloud KMS, or Azure Key Vault. `display_name` is a friendly name that you choose. The part of this Claude Platform Admin API call that differs between providers is `provider_config`.

```python
external_key = client.organization.external_keys.create(
    display_name="<friendly-name>",
    geo="us",
    provider_config={"type": "aws", "kms_arn": "<key-arn>"},
)
```